A platform lead at an online retailer is reorganizing how Claude Code rules reach her teams. She plans to switch the overall arrangement and reshuffle the sequence of member groups, and she doesn't want a halfway state in which one change has landed and the other hasn't.

The Claude API's beta endpoint Update Claude Code Managed Settings Configuration fits this job:

```
POST /v1/organizations/claude_code/managed_settings/configuration
```

It changes the organization's Claude Code managed settings mode, the RBAC Group order, or both. RBAC Groups are the groups that an organization's members belong to, and each can carry its own managed settings. The update happens in one atomic write, so when she sends the new mode and the new order together, they take effect as a single change. On another day she can use the same endpoint to alter only the mode or only the order. A GET on the same path retrieves both values.